**My Claude API batch post-processor writes every non-errored result straight to the database, and a few rows came out blank. Could refusals be slipping through?**

They could. A refused request in a Claude API batch isn't reported as errored: its `result.type` is `"succeeded"`. The refusal shows one level down, in the result's message, which has `stop_reason: "refusal"` and the same `stop_details` object that you'd get outside a batch.

A refusal that arrives before any output has empty `content`, which would explain blank rows. One that arrives partway through leaves incomplete blocks that should be discarded. Add a second check after `result.type`: read the message's `stop_reason`, and route anything equal to `refusal` away from the database write.